**Q: Zoom Web SDK: how do I list existing breakout rooms and get their IDs?**

Use `ZoomMtg.BreakoutRoom.getBreakoutRooms`. Like the other Web SDK methods under `ZoomMtg.BreakoutRoom` in the Breakout Rooms reference of the Zoom plugin for Claude, it takes an options object with `success` and `error` callback functions. The `success` callback receives a response whose `response.result.rooms` holds the rooms. Each room carries its ID in a field named `boId` and its name in `name`.

```javascript
ZoomMtg.BreakoutRoom.getBreakoutRooms({
  success: (response) => {
    const rooms = response.result.rooms;
    rooms.forEach(room => {
      console.log(`Room ID: ${room.boId}, Name: ${room.name}`);
    });
  },
  error: (error) => console.error('Error:', error)
});
```